A surf-forecast app in Sydney calls Claude Sonnet 5.5 on Amazon Bedrock as `au.anthropic.claude-sonnet-5-5`. Its developer intends to try Claude Sonnet 5.6 by editing only the last digit.

That edit yields a combination that Anthropic doesn't list. An inference profile ID is a routing prefix, a period and a base model ID, and each model takes its own set of prefixes. Five models take only `global` and `us`, not `eu`, `jp` or `au`:

- Claude Opus 5.6: `anthropic.claude-opus-5-6`
- Claude Sonnet 5.6: `anthropic.claude-sonnet-5-6`
- Claude Fable 5.1: `anthropic.claude-fable-5-1`
- Claude Fable 5: `anthropic.claude-fable-5`
- Claude Mythos 5.1 (limited availability): `anthropic.claude-mythos-5-1`

To run the trial, he passes `global.anthropic.claude-sonnet-5-6` or `us.anthropic.claude-sonnet-5-6`; to keep `au` routing, he stays on Claude Sonnet 5.5. AWS adds prefixes over a model's life, so its Anthropic model cards may show more.